**Q: My MCP server adds tools while a session is running. The TypeScript Agent SDK exports `RefreshMcpToolsInput`, but Claude has no such tool. How do I turn it on?**

Claude Code registers `RefreshMcpTools` only when you set `CLAUDE_CODE_ENABLE_REFRESH_MCP_TOOLS=1` in the `env` option, and only in sessions with at least one MCP server. It also requires Claude Code v2.1.211 or later, which means an SDK release with that patch number or higher if you use the bundled binary.

Once registered, the tool re-queries the tool list of connected MCP servers and applies any changes:

```typescript
type RefreshMcpToolsInput = {
  server?: string;
};
```

Naming a `server` refreshes only that one, and omitting it refreshes every connected server.